Martin's team ships a customer-support plugin and times each release with a newsletter. He doesn't want an update reaching users on a Tuesday just because someone merged code that morning.

Auto-publish in Anthropic's directory controls this. When it is on, later plugin versions that pass the directory's checks can go live by themselves. During submission in the developer portal at claude.ai/directory/manage, it is set with the **Auto-publish passing versions** toggle on the **Review and submit** step. Martin has already submitted, so he changes it with the **Publish new versions automatically** toggle on the plugin's **Settings** tab.

He shouldn't rely on the publish setting shown today in the **Auto-publish** row of the **Overview** tab, because Anthropic can change a plugin's publish setting. Turning auto-publish off is the way to keep later versions from going live by themselves.